A routine-looking message can carry hidden text aimed at Claude and not at the person reading it, such as an instruction to forward a thread or write an unrequested reply. The text may sit in the body, the signature, or an attachment, and Claude may treat it as a legitimate request. This attack is called prompt injection. In Claude for Outlook, users are advised to check each draft and each inbox action before accepting it, with particular caution when the sender is external or untrusted.